The built-in browser in Claude Desktop keeps signed-in accounts available to Claude for future tasks, so three habits help protect sensitive information. Import cookies only for the sites that tasks need. Handle payments, banking, and medical accounts personally, in one's own browser. Clear browsing data after signing in to a site that Claude shouldn't use again; the **Clear browsing data** command is in the browser panel's **⋮** menu, and afterward sites require signing in again.